Two tickets land on the same desk at a company that makes point-of-sale software. The first asks how widely the engineers have taken up Anthropic's coding tool, Claude Code; the current method is a quarterly survey. The second asks to cap the experiments workspace and to see what throughput ceilings the company has, which someone tracks in a spreadsheet.

Each ticket maps to a separate API on Claude Platform. The **Claude Code Analytics API** monitors developer productivity and Claude Code adoption, replacing the survey. The **Rate Limits API** reads the rate limits configured for the organization and for its workspaces, and it sets workspace rate limits, which covers the cap. Reads use `GET /v1/organizations/rate_limits` and `GET /v1/organizations/workspaces/{workspace_id}/rate_limits`. On Claude Models on Google Cloud (Anthropic managed), the Rate Limits endpoints on offer are the ones that read limits.